The first host role passes to the second install when the certificate option of a Claude Enterprise MCP tunnel changes. Docker Compose hosts that you added earlier still use the first install's certificate authority (CA), so each has to be moved. After the second install passes the tool call test, remove the host and add it again from the second install, working with that host's own name and directory.